**Memo: what to expect after the Compliance API is switched on**

To: engineers building on the Activity Feed

The Activity Feed, at `GET /v1/compliance/activities`, is the Compliance API endpoint for seeing what happened across the organization. It covers six areas: authentication, chats, files, projects, administration, and the platform. The most recent entry is listed first, and entries with identical `created_at` timestamps are ordered by activity ID.

**History begins at enablement.** Recording starts when the Compliance API is first enabled for the organization, and nothing earlier is filled in afterward. One category can be older. For organizations enrolled in Access Transparency, those events are recorded even while the Compliance API is off, so the feed can include some from before the enablement date.

**Entries last 6 years.** That is the retention period for activities.

**New entries appear quickly.** Expect to be able to query an activity within 1 minute of its occurring. Allow more time for some `ccr_session_deleted` activities, and note that Security posture activities can lag as well.

**Connecting.** A call to `api.anthropic.com` sends the key and the API version as headers:

```bash
curl --fail-with-body -sS \
  "https://api.anthropic.com/v1/compliance/activities?limit=1" \
  -H "x-api-key: $ANTHROPIC_COMPLIANCE_ACCESS_KEY" \
  -H "anthropic-version: 2026-10-21"
```

Teams on Claude Platform on AWS or Claude Models on Google Cloud (Anthropic managed) authenticate with the platform's credentials and call the platform's base URL instead of sending a key.